**Q: If I tell Claude Code Desktop to test on iPhone 17, it reserves that simulator so my other sessions stay off it, right?**

A: No, naming a simulator doesn't reserve it. When a session's prompt names a simulator, Claude uses it even if another parallel session is already on it, so two prompts that both say iPhone 17 share one device. To give each session its own simulator, name a different one in each prompt, such as iPhone 17 in the first and iPhone 17 Pro in the second.

The iOS Simulator pane is a macOS public beta on Pro, Max, Ultra, Team, and Enterprise plans. It's unavailable through third-party providers and in Enterprise organizations with a HIPAA configuration enabled.